A strategy consultant is preparing a talk on companies that treat AI as a company-wide program and wants to know what one such program contains and what it tracks. Rakuten's "AI-nization" strategy, described in Anthropic's case study on Rakuten's use of Claude Code, weaves AI throughout the company's entire business operations. It includes building AI agents and large language models in two ways: using the best open models, and from the ground up. The case study says this gives Rakuten a unique understanding of the technology's potential. On measurement, Rakuten's key metrics include innovation velocity, test coverage and an "AI-nization ratio." The case study credits a wider pool of contributors to technical projects with accelerating innovation velocity.